A school district's IT coordinator added a new tool for teachers in Claude Desktop, and it won't connect. In `main.log` on a teacher's laptop, the `[error]` line with the server's name and the word `failed` reads:

```text
Unexpected content type: text/html
```

For a managed MCP server, this means the request received a web page with a success status in place of the MCP server's response, and `main.log` didn't record the page. It can be a block page from the network, or a website that the entry's **URL** points to.

The coordinator checks the configuration first, confirming that the entry's **URL** is the MCP server's endpoint. If the URL is right, the next step is asking the network team whether a firewall or secure web gateway blocks MCP traffic to the server's host. If one does, the team needs to allow that traffic.